A museum network's IT developer prepares a quarterly slide on its Claude Enterprise rollout. The director asks how many people use it, how many invitations remain unanswered, and which shared tools have caught on. He has been counting by hand.

The Claude Enterprise Analytics API answers these questions with two kinds of data. Activity summaries give organization-level daily, weekly, and monthly active users, seat counts, and pending invites. He can set monthly active users beside the seat count and report the outstanding invites directly.

Adoption breakdowns cover classic projects, the new projects experience, skills, and connectors, which shows the director where usage has settled.

Both kinds are engagement and adoption data, available on all Enterprise plans. He needs an Analytics API key with the `read:analytics` scope, created by the primary owner in claude.ai, and sends it in the `x-api-key` header to endpoints under `/v1/organizations/analytics/`.